# Decision guide: can webhooks watch this storage bucket?

Customer-owned storage buckets (External Storage in the Admin API) can be monitored with `external_storage.failed` and `external_storage.recovered`, two events from organization webhooks, a beta feature of the Claude API. Both depend entirely on Anthropic's daily check of your buckets. Four questions show how far you can lean on them.

**Does the daily check cover the bucket?** It does if a workspace uses the bucket for Sealed Safety Data. It also does if the bucket's status is `draining`, which applies to buckets that workspaces have stopped using. If Transcripts and Safety Cases are all that the bucket receives, don't rely on these events.

**Are organization webhooks turned on?** Without them, your organization can't receive the events. An organization that has only customer-owned storage, and doesn't have HIPAA readiness enabled, contacts its Anthropic account team for access. HIPAA readiness rules organization webhooks out.

**Who else hears about a failure?** Anthropic usually emails members whose role allows managing encryption keys, `admin` for example, when a bucket fails or recovers. Having an encryption key is not a condition for those emails.

**Could a key failure silence the endpoint?** This matters if your default workspace has an encryption key that encrypts the endpoint's name, description, or signing secret. Should that key fail, you might miss every event until it works again, storage events included. The key's own `external_key.failed` event, which reports that your key management service keeps refusing it, might be lost for the same reason, so the webhook channel may give no warning of its own silence.